**The usage tier's monthly spend cap and Linked billing**

The monthly spend cap of your usage tier relates to Linked billing in two ways. Usage that your app charges to a customer's Claude organization isn't counted toward the cap. Reaching the cap, however, affects everything: the Claude API then refuses all of your organization's requests, including the ones that a customer would have paid for. The error for this refusal is `enforced_spend_limit_reached`. Linked billing is a beta feature of Claude Platform OAuth.